A new hire on a podcast network's ad-scheduling tool can see every private-server connection in the Claude Console and read its details, yet cannot change any of them. Her task is to retire one that a discontinued show used.

Nothing is broken; her role sets the limit. These connections are MCP tunnels, a research preview feature of Claude Platform that routes traffic to MCP servers in a private network. The developer role can view the **MCP tunnels** page and tunnel details but cannot change them. Archiving a tunnel takes the admin role in the organization, the same role that creates tunnels, rotates the token and manages certificates.

She passes the tunnel's name and workspace to an admin. The admin selects that workspace, opens the tunnel's row menu and selects **Archive**, which is permanent and stops connections immediately.